**Q: We're rolling out the Claude apps gateway and our IT team asked for the SCIM endpoint so they can provision accounts. Where is it?**

There isn't one, and you don't need it. The Claude apps gateway holds no user directory, so SCIM would have nothing to sync into. Every request is authorized from the token that your identity provider (IdP) issued: the gateway reads the user's group membership from the token's `groups` claim and checks it against the policies in the `managed` block of `gateway.yaml`. That means no roster to enumerate and no accounts to create ahead of time. Tell IT to add users and assign groups in the IdP itself, and the gateway's policies will match on those groups.